**The `tool_results` list in a Python Claude tool loop**

`tool_results` is an application-side list, emptied at the start of each pass through `while response.stop_reason == "tool_use"`. It gathers one `tool_result` block for every `tool_use` block in the Claude API response, with successes and `is_error` failures side by side. Once it is filled, the code appends `response.content` as the assistant message, appends the entire list as one user message, and calls `client.messages.create` from the Anthropic Python SDK again.

```python
messages.append({"role": "assistant", "content": response.content})
messages.append({"role": "user", "content": tool_results})

response = client.messages.create(
    model="claude-opus-5-6",
    max_tokens=1024,
    tools=tools,
    messages=messages,
)
```